**Claude Opus 5.6 hit `max_tokens` mid-thought and the summary is blank. Shouldn't I get a partial one?**

*I set `display: "summarized"` and I'm not even streaming, so I expected a summary of whatever reasoning happened.*

On Claude Opus 5.6 and Claude Sonnet 5.6, the summary in a `thinking` block arrives only after that block's reasoning ends. When something cuts the reasoning short, the block comes back without a summary. Three kinds of interruption do this: a refusal, an error, or a limit such as `max_tokens`.

Turning streaming off makes no difference, because streaming and non-streaming Claude API requests behave alike here. Handle the underlying cause in your stop reason logic or your handling of error events, and let your display code accept an empty `thinking` field.